Two codebases power a library's reading-recommendation bot, and each uses a different Claude SDK. Both stream from Claude Haiku 5.5 and rely on the SDK to retry on a second model when a safety classifier cuts a reply short. The maintainer wants to know which cut-off replies will get that second try.

The retry in the SDK is called client-side fallback. With Claude Haiku 5.5, it retries only some of the refusals that occur in a stream. Which ones qualify is listed for each SDK in the Client-side fallback reference, so the maintainer should read the entry for both SDKs instead of assuming that one list describes the other.

Server-side fallback can't fill the gap, since it isn't available on Claude Haiku 5.5. Both codebases should keep checking for `stop_reason` `"refusal"` at the end of the stream to handle whatever isn't retried.